Two pages with the same figures can leave a meeting arguing over which one is correct, so the Claude for Manufacturing plugin allows a single publisher for its dashboard of morning numbers, downtime log, exceptions and maintenance picture. That publisher is Chain 3, which runs nightly. Chain 4, triggered by a breakdown, only offers the page in the conversation, and so does `daily-production-report` when it runs by itself. The dashboard in question is the Operations command-center page.